Where does an image returned by an MCP tool appear in a Claude API response? It is included in the `mcp_tool_result` block, and Claude receives the image too, when the request opts in to a beta feature of the MCP (Model Context Protocol) connector. Anthropic launched that beta, called images from MCP tools, on December 18, 2026. The opt-in is the beta header `mcp-client-2026-11-21`.